**`str_replace` and the exactly-one-location rule**

`str_replace`, the Claude API text editor tool command that swaps `old_str` for `new_str`, should be applied only when the replacement matches exactly one location in the file. That check avoids unintended edits. Two related duties accompany it: validate all inputs to prevent unintended changes, and handle errors gracefully. If several places match, the application can report that to Claude in an error result:

```json
{
  "type": "tool_result",
  "tool_use_id": "toolu_01A09q90qw90lq917835lq9",
  "content": "Error: Found 3 matches for replacement text. Please provide more context to make a unique match.",
  "is_error": true
}
```